A community college instructor is planning a workshop on prompt writing with a tight budget. He needs to know which model the course material was built around and how it compared with the alternatives.

Anthropic's Prompt Engineering Interactive Tutorial was written to use Claude 3 Haiku, which its README called Anthropic's "smallest, fastest, and cheapest model". The same README named two other Anthropic models, Claude 3 Sonnet and Claude 3 Opus, described both as more intelligent than Haiku, and called Opus the most intelligent.

The main README of the anthropics/courses GitHub repository gives a reason for the choice: the courses often favor Claude 3 Haiku, described there as the lowest-cost model, to keep API costs down for students following along. It adds that learners are free to use other Claude models if they prefer, so the instructor is not bound to Haiku.